Appliance manuals feed a repair shop's troubleshooting chatbot. Most are ordinary PDFs and a few are scans of paper booklets. Unsure which Python library is best, the developer wrote "You can use pypdf, or pdfplumber, or PyMuPDF, or pdf2image, or..." and left the choice to Claude.

In an Agent Skill, meaning the `SKILL.md` instructions and files that Claude loads for a task, a list like that is confusing. Several approaches belong there only when necessary. The better pattern names one default and adds an escape hatch, which is a stated alternative for the special case:

````markdown
Use pdfplumber for text extraction:
```python
import pdfplumber
```

For scanned PDFs requiring OCR, use pdf2image with pytesseract instead.
````

Ordinary manuals go through pdfplumber. The scanned booklets need OCR (optical character recognition), so they take the pdf2image and pytesseract route.